It is Thursday, and the only people partner at a growing design studio has four jobs on his list. He must work out what a new position should pay, spot who on one team might be about to leave, test a few alternative pay ranges, and get a letter out to the candidate everyone liked best.

According to Ravio's listing in the Claude marketplace, the Ravio MCP covers each of these. It says a user can price a role, find flight risks across a team, model band scenarios, or draft an offer letter for a top candidate, "all in one conversation" with Claude. The listing ties this to the data: the MCP connects Claude to Ravio's compensation benchmarks alongside the user's own pay and salary bands. He needs an Admin, HR, Market Analyst, or Recruiter role on a paid Ravio plan to use it.